**Q: Sentry autofix quickstart: how do I test whether the stored Sentry credential still works?**

Use the `ant` CLI. In this anthropics/claude-quickstarts project, the vault ID is in `claude-lock.json` under `./agents/issue-fixer/vault.yaml`. List the vault's credentials to get the credential ID, then validate it:

```bash
ant beta:vaults:credentials list --vault-id <vault-id>      # find the credential ID
ant beta:vaults:credentials mcp-oauth-validate \
  --vault-id <vault-id> --credential-id <credential-id>
```

The status comes back as `valid`, `invalid` or `unknown`, along with the refresh or MCP step that failed. You can run the check at any time. The `sentry-login` helper runs the same probe right after it stores the credential and prints `credential: validation status <status>`.